**Inheriting an agent with nothing to compare savings against**

Tom took over a warranty-claims agent from a colleague who left. He has ideas for cutting its Claude API bill but no number that would prove any of them worked.

He needs a baseline: a measured run of the agent in its unoptimized state. The Claude Cookbook guide "Cost Optimization on the Claude API" (August 9, 2026) treats its example agent as inherited in just this way. Its baseline uses Opus at `effort=high` with the full tool loop, no prompt caching and no context management. The guide's recorded run got 10 of 10 insurance claims correct at about $0.29 per task, and later optimizations aimed to come in under that cost while keeping all ten correct. Tom should run his agent unchanged over a small eval, save pass rate, turns and cost per task, and repeat across many trials because results vary between runs.